Contacting an upstream project, filing a vulnerability report and posting a public patch are all left to the user. Claude's part ends earlier: it leaves the gate patches in `gates/`, lets its own report serve as the writeup, and halts before anything is published or reported. This boundary is written into the attack-surface-analysis skill of the Claude Security plugin, at Stage 1, Default Attack Surface Reduction.